**Three empty nested attributes in a vault credential's refresh configuration**

Reading the token refresh settings of an MCP OAuth credential from an Anthropic vault turns up three nested attributes whose schemas contain no fields. They are named `none`, `client_secret_post` and `client_secret_basic`, and all are read-only. Their parent is `auth.mcp_oauth.refresh.token_endpoint_auth` in the `anthropic_beta_vault_credential` data source, which ships with the Anthropic Terraform provider, now in public beta.

```
auth.mcp_oauth.refresh.token_endpoint_auth.none
auth.mcp_oauth.refresh.token_endpoint_auth.client_secret_post
auth.mcp_oauth.refresh.token_endpoint_auth.client_secret_basic
```